Taking one agent to production leaves an enterprise with seven things besides the agent. Six are artifacts: checkpoints for prioritizing use cases, MCP (Model Context Protocol) servers, the agent runtime, the eval suite, a framework for acceptance criteria, and runbooks. The seventh is a team that understands the build methodology more deeply after completing the loop once. Anthropic's forward deployed engineers list these in the December 2026 article on their playbook, where they argue that a repeatable process is worth as much as the production agent.